Usage that runs on Claude Platform on AWS ahead of private offer acceptance stays undiscounted, as there is no retroactive adjustment. To have discounts applied correctly, certain customers should talk to an account representative, from either AWS or Anthropic, before they begin using the platform. The customers in question are those who already hold an Amazon Bedrock private offer.